**Nothing left to report: can the final tool result be empty?**

*My last progress update (`status: "running"`) already contained all the job's output. I assumed I should close the call with `status: "completed"` and no content. Any downside?*

There is one. With async tools on the Claude Messages API, a `completed` result with no `content` is accepted, but Claude might respond by calling the `wait` tool, which it uses to pause for results, expecting more output. End the call with a final result that has short `content`:

```json
{
  "type": "tool_result",
  "tool_use_id": "toolu_01",
  "content": "Job 12 has finished."
}
```

A final result doesn't need a `status`, so this block omits it. The `tool_use_id` is the ID of the original call.